The Sonos plugin for Claude, which controls a Sonos system from a conversation, lists ten playback tools in the Claude marketplace. Nine have names beginning with `play_`, and the tenth is `pause`:

```
play_album
play_artist
play_track
play_playlist
play_radio
play_station
play_sonos_favorite
play_sonos_playlist
play_player_line_in
pause
```

The list includes both `play_playlist` and `play_sonos_playlist` as separate tools, and likewise both `play_radio` and `play_station`.